At a regional bank, Lucia's internal assistant has hundreds of possible operations. She currently guesses which dozen a conversation will need and sends only those to Claude, and the guess fails whenever an employee changes topic.

Client-side tool search fits this problem. The Claude Cookbook recipe "Tool search with embeddings" (November 24, 2025), written in Python with `claude-sonnet-5-5`, defines `tool_search` as a meta-tool, meaning a tool whose job is to find other tools on demand. In that setup, when Claude needs a capability it doesn't have, it calls `tool_search` with a natural-language query such as "currency conversion". Lucia's own code compares that query with embeddings of her tool definitions and sends back the matching tools in the result. Claude can use those newly discovered tools immediately, so the choice follows the task as it unfolds instead of her advance guess.